### One "think less" instruction for all my Claude models?

*Replies feel slow across whole conversations, even after I picked an effort level. We run a few models, Claude Sonnet 5.6 among them.*

A system prompt line applies to every turn, and this one asks for less adaptive thinking (the mode in which Claude determines per request whether to think):

```text
Thinking adds latency and should only be used when it will meaningfully improve answer quality, typically for problems that require multistep reasoning. When in doubt, respond directly.
```

Treat Claude Sonnet 5.6 separately. Asking that model for a direct answer can cause mistakes in multistep calculations. To reduce its thinking, start the conversation with the system prompt text from the Claude Sonnet 5.6 prompting guide. On any model, asking for less thinking can lower quality on tasks that need it.